A Shopify order, a Stripe payment, a Calendly booking or a new Google Sheets row can each set off an automation built from a Claude chat. So can email in Gmail or Outlook, a webhook, Facebook Lead Ads, and the form tools Typeform, Jotform and Google Forms. All of these appear among the triggers, or starting events, in the Claude marketplace listing for the Zapier connector.